"Lock it out" is the wording Claude uses for a machine's lockout line in the Claude for Manufacturing morning report, because the line gives an instruction and does not report a status. The phrases "it is locked out" and "keep it locked out" are permitted only when a person or a record confirms the lockout, and that confirmation does not remove the lockout lines from the page. The rule covers the page, summaries and messages produced under the `morning-plant-pulse` skill.